**Q: I inherited a service whose config says `claude-sonnet-4-6`. The previous owner's notes call it "the latest Sonnet." Is that accurate?**

Those notes are out of date. `claude-sonnet-4-6` is the model ID for Claude Sonnet 4.6, which Anthropic released on February 17, 2026 and now classifies as a legacy model. The current Sonnet model is Claude Sonnet 5.6.

Your service isn't broken by this, since Claude Sonnet 4.6 remains available. Anthropic does suggest that developers on Claude Sonnet 4.6 consider migrating to Claude Sonnet 5.6, and it publishes a migration guide that describes what changes when you move from Claude Sonnet 4.6 to Claude Sonnet 5.6. Read that guide before you change the model in your config.